**A switched-off tool that still ran**

Tomasz, a game developer, added his own local MCP server for managing art assets to Claude Desktop on 3P. He set its `purge_cache` tool to **Blocked** so that Claude wouldn't touch it. During a Code session in WSL, the interactive panel that the server displays ran that tool anyway, and no prompt appeared.

The panel is an MCP App, a widget that Claude Desktop shows in place of a plain-text tool result. From Claude Desktop 19.28495.1, in a Code session on the device or in WSL, the widget of a user-added local server can call its own server's tools with no approval prompt. That includes a tool that the user turned off or set to **Blocked** for Claude.

An organization-level block does stop the widget. If an administrator lists `mcp__<server>__<tool>` in `disabledBuiltinTools`, Claude Desktop refuses the widget's call.